**I saw `"safeguards_review"` while looking at Anthropic's Compliance review types. Am I right that it means Anthropic flagged the item for us to look at?**

That's what it means. In Anthropic's beta Compliance review API, `BetaComplianceReviewReadReason` states why a review item is readable. Its only listed variant is the object `BetaComplianceReviewSafeguardsReason`, whose `type` field has this value:

```
type: "safeguards_review"
```

The API reference describes that reason as "Anthropic flagged the item for your organization to review." No other read reason is listed, so `"safeguards_review"` is the one documented explanation for why your organization is able to read a review item.